Planning next quarter's work, the lead on a sports-ticket resale bot lists what the bot should gain: several agents cooperating, stored logins for outside services, and saved memory. She budgets time for a new opt-in flag per item and asks whether that is right.

Mostly it is not needed. The bot already runs on Claude Managed Agents, in beta, where agents and sessions are enabled by `managed-agents-2026-04-01`. That same header also enables Outcomes, Multiagent, Vaults, Credentials and Deployments, so adopting any of those brings no new header.

Memory Stores is the feature with a header of its own, `agent-memory-2026-07-22`, which replaces the first one on memory store endpoints. The two must not be combined on a memory store request, because that returns a 400. With the Anthropic SDK, `client.beta.vaults.*` and `client.beta.deployments.*` get the general header automatically, and `client.beta.memory_stores.*` gets the memory one.